**Underscore prefixes in public modules of the Anthropic Python SDK**

CLAUDE.md, the contributor guide in Anthropic's Python SDK repository (anthropics/anthropic-sdk-python), sets a naming rule for modules that users import from, such as `lib/tools/mcp.py`. In such a module, only the names that make up the public API are written without a leading underscore, and `__all__` lists those names. Everything else defined at module level, whether a helper, a constant or a TypeVar, gets a `_` prefix. The one exception is imported names, which keep their own spelling.